The 4D Framework is another name for Anthropic's AI Fluency Framework. It breaks AI Fluency, the ability to interact with AI systems in effective, efficient, ethical, and safe ways, into four competencies: Delegation, Description, Discernment, and Diligence. These competencies are interconnected, and Claude Academy's AI Fluency for Creative Work course describes them as interlocking.